The `demand-letters/` folder belongs to the Litigation Counsel plugin (`litigation-legal`) in Anthropic's claude-for-legal GitHub repository, a plugin built for in-house litigation counsel. It is the home of pre-litigation demand work and holds the work product for every demand letter the counsel sends. The folder's README lists five kinds of letter that belong there: payment demands, breach/cure notices, cease-and-desist letters, employment separation demands and preservation demands.